**Q: I assume the files from the Playground plugin in the Claude marketplace pull in a separate stylesheet or a JavaScript library that I have to keep alongside them. Right?**

No. Every playground that the Playground plugin generates is a single HTML file. A playground is the plugin's interactive explorer, with visual controls, a live preview panel and a prompt output. All of its CSS and all of its JavaScript are written inline, meaning inside that one HTML file rather than in separate files. As a result, it requires no external dependencies. This holds for every playground the plugin makes, which is why its marketplace listing describes them as "self-contained single-file explorers".